**Where to learn `@mcp.tool` registration and FastMCP patterns**

Writing a Model Context Protocol (MCP) server in Python with FastMCP involves initializing the server, defining Pydantic models and registering tools with `@mcp.tool`. One guide shows patterns or examples for each of these, and it adds complete working examples and a checklist for quality. That document is the Python Implementation Guide, one of the language-specific guides that come with mcp-builder, a skill Anthropic publishes on GitHub in anthropics/skills.